Every failed plugin publish at a florist delivery service is logged as a bare number such as "409", and on-call staff cannot tell the causes apart.

The Plugins API for Claude Enterprise organizations adds `error.details.error_code` when one status has several causes that need different handling:

- 409: `plugin_name_taken`, `skill_name_taken`, `scan_pending`
- 400: `scan_failed`, `cmek_key_disabled`, `cmek_key_network_blocked`, `unsupported_charset`
- 403: `sandbox_egress_restricted`
- 503: `registration_pending`

New codes might be added, and a code the tool does not recognize should be treated like its status. This Python sketch reads the parsed error body and falls back accordingly:

```python
code = body["error"].get("details", {}).get("error_code")
handler = by_code.get(code) or by_status[status]
```

Logging both the code and the status gives on-call staff the actual cause.